To trace odd replies from a hotel concierge chatbot, a backend developer generates her own random tag for each Claude API call and hand-types the account and project next to it. The typed labels drift out of date.

Successful Claude API responses already carry three identifying headers together:

```http
HTTP/1.1 200 OK
request-id: req_018EeWyXxfu5pfWkrYcMdjWG
anthropic-organization-id: 0d0e7a3b-52f1-4c7e-9a51-3f6f2f7c1b9e
anthropic-workspace-id: wrkspc_01JwQvzr7rXLA5AGx3HKfFUJ
```

`request-id` identifies the request, and `anthropic-organization-id` identifies the organization. `anthropic-workspace-id` names the workspace, the section of the organization that the API key or access token resolved to, which may be the default workspace. Logging all three replaces the typed labels.

The logger should treat the workspace header as optional. It is absent when the credential resolves to no workspace, as on Admin API requests, and when a request fails before authentication completes, such as a 401 error.